**Q: We run Infor M3, but every example in the Claude for Manufacturing plugin seems to be NetSuite. Does that mean the plugin only works with NetSuite?**

No. The Claude for Manufacturing plugin's ERP connector covers both Oracle NetSuite and Infor M3. NetSuite is the worked example throughout the skills because it was the first of the two to be supported.

The differences for M3 are collected in one shared file, `shared/erp-connectors.md`. It maps each record the plugin reads to a NetSuite record and an M3 call, and it lists the inputs M3 does not supply along with their fallbacks. The file carries a direct instruction about when to consult it: "Read it before any M3 pull."